**Using `runUntilDone()` and reading its result (PHP SDK)**

`runUntilDone()` is the method that delivers the last message from the tool runner, the beta helper in Anthropic's PHP SDK that executes Claude's tool calls. The answer is printed by looping over the message's `content` and echoing blocks whose `type` is `'text'`. `$getWeather` and `$calculateSum` are `BetaRunnableTool` objects defined earlier.

```php
$client = new Client();
$runner = $client->beta->messages->toolRunner(
    maxTokens: 1024,
    messages: [['role' => 'user', 'content' => "What's 15 + 27?"]],
    model: Model::CLAUDE_OPUS_5_6,
    tools: [$getWeather, $calculateSum],
);

$finalMessage = $runner->runUntilDone();
foreach ($finalMessage->content as $block) {
    if ($block->type === 'text') {
        echo $block->text, "\n";
    }
}
```